Yuki, a Mac administrator at an architecture firm, is puzzled. A colleague pushed a Claude Code policy through a configuration profile last month, Yuki added a `managed-settings.json` file with extra rules this week, and on machines that have both, only one set of rules seems to be in effect.

That is the default behavior of Claude Code managed settings. When more than one delivery mechanism brings a policy to the same machine, Claude Code uses one of them and ignores the others. The four mechanisms are server-managed settings, MDM or OS-level policy, the managed settings file, and the Windows `HKCU` registry.

Yuki shouldn't count on a second mechanism adding its keys to the first by default. Claude Code does offer an opt-in that applies every source, so she can either turn that on or put all of the rules into one mechanism.